`client.Messages.CreateStreaming(parameters)` accepts a `MessageCreateParams` and returns an `IAsyncEnumerable` of response chunks in the Anthropic C# SDK. Each chunk can be processed individually as soon as it arrives from the Claude API, with no wait for the full response. C# code consumes the sequence with `await foreach`:

```csharp
await foreach (var message in client.Messages.CreateStreaming(parameters))
{
    Console.WriteLine(message);
}
```